`commandClient.send()` sends data over the command channel in the Zoom Video SDK for Web. The command client is obtained from the main client with `client.getCommandClient()`. As an example payload, the partner-built Zoom plugin's architecture guide builds an object with a `type` of `'reaction'` and an `emoji` field, converts it with `JSON.stringify` and awaits the send.

```javascript
// Command channel
const commandClient = client.getCommandClient();
await commandClient.send(JSON.stringify({ type: 'reaction', emoji: '👍' }));
```